**Q: PR Steward went quiet on my pull request near the end of the month. How do I tell whether it hit a budget, and do I need to restart it by hand?**

Look at the pull request's comments first, because PR Steward posts a comment there when it reaches a spend limit.

If the limit was PR Steward's own monthly limit, set in the **PR Steward** row at **Organization settings > Usage**, or your organization's usage-credit limit, then PR Steward has paused. Once usage credits can pay again, it picks up at the next push or comment on the pull request, with no manual restart.

Other limits behave differently. At a repository's spend cap, for example, PR Steward stops on that pull request, and a person with write access can start it again.